The clinical-trial-protocol-skill in Anthropic's anthropics/life-sciences repository gives Claude a rule for errors in its Research Only workflow, the mode that runs Step 0 (collecting intervention information) and Step 1 (clinical research and FDA guidance). If either step fails, Claude is to ask the user whether to retry or exit. It is also to save the current state, which lets the work be resumed later.